**The four failure classes**

Refusal, harness-or-serving error, timeout and genuine failure are the four failure classes recorded per attempt when running an eval to hill-climb a Claude-powered app. The labels keep unlike outcomes from merging into one rate. A safety refusal is not a capability failure, so zeros from refusals are reported separately from zeros caused by lack of capability. An attempt that the harness killed is neither a refusal nor a capability failure and is not counted in either group.